A recipe and meal-planning app routes conversations among several Claude models. Its developer wants long chats summarized automatically and needs to check that every model in the router can do it.

Threshold compaction, a beta feature (header `compact-2026-01-12`) in which the API summarizes older context at a token threshold, supports these models:

- Fable: `claude-fable-5-2`, `claude-fable-5-1`, `claude-fable-5`
- Mythos: `claude-mythos-5-2`, `claude-mythos-5-1`, `claude-mythos-5`, `claude-mythos-preview`
- Opus: `claude-opus-5-6`, `claude-opus-5-5`, `claude-opus-5`, `claude-opus-4-8`, `claude-opus-4-7`, `claude-opus-4-6`
- Sonnet: `claude-sonnet-5-6`, `claude-sonnet-5-5`, `claude-sonnet-5`, `claude-sonnet-4-6`
- Haiku: `claude-haiku-5-5`, `claude-haiku-4-5-20251001`

If the router sends quick ingredient questions to `claude-haiku-5-5` and weekly plans to `claude-opus-5-6`, both routes are covered. Each Messages API request opts in by adding `{"type": "compact_20260112"}` to `context_management.edits`.